**Which Python client class works with Foundry?**

A Python developer who wants to call Claude through Foundry keeps the same library, the Anthropic Python SDK, and changes the client class. Where code would otherwise create an `Anthropic` client, Foundry code creates a different one, named `AnthropicFoundry`. After that swap, a request goes out with `client.messages.create`, as in this call to `claude-sonnet-5-6`:

```python
from anthropic import AnthropicFoundry  # instead of Anthropic

client = AnthropicFoundry(api_key="...", resource="my-resource")

message = client.messages.create(
    model="claude-sonnet-5-6",
    max_tokens=1024,
    messages=[{"role": "user", "content": "Hello!"}],
)
```